**Which tunnel-capable API is paired with a required MCP beta header?**

Two APIs can call private Model Context Protocol (MCP) servers through MCP tunnels on Claude Platform, in research preview: Claude Managed Agents and the Messages API. Only the second appears in the feature's required beta headers. A developer writing Messages API calls to a tunneled server therefore sends one of the `mcp-client-*` values, namely `mcp-client-2025-11-20`, `mcp-client-2026-09-15` or `mcp-client-2026-11-21`. That listing has no entry for Managed Agents.